**`supportsFastMode` in Claude Desktop on third-party (3P)**

`supportsFastMode` is an optional field on an object entry in `inferenceModels`, the key listing the models in the picker of Claude Desktop on third-party (3P). With the value `true`, it lets users turn on fast mode for that model in Code sessions. The field is set per entry, next to `name`, which holds the model ID (a placeholder in this example):

```json
{
  "inferenceModels": [
    { "name": "<model-id>", "supportsFastMode": true }
  ]
}
```